More than 650 agent-generated pull requests were being merged into production at Spotify each month, according to Anthropic's case study "Spotify cuts migration time by 90% with Claude Agent SDK." The same document put the time saved on complex code migrations at up to 90%, measured against engineers writing those migrations by hand. Both numbers describe one system: an autonomous background coding agent that Spotify built with the Claude Agent SDK and connected to Fleet Management, its framework for changing many repositories at once.